**`serverUrl` entries in `allowedMcpServers`**

A `serverUrl` entry controls remote MCP servers in the `allowedMcpServers` list of the JSON on the Enterprise Admin Console's **Claude Code** page. With the value `*`, the entry allows every remote server that the organization hasn't blocked. Replacing `*` with specific URLs, one entry for each server, allows only those servers:

```json
{
  "allowManagedMcpServersOnly": true,
  "allowedMcpServers": [
    { "serverUrl": "https://one.example.com/mcp" },
    { "serverUrl": "https://two.example.com/mcp" }
  ]
}
```

When the `*` entry is absent, a remote server that a developer, project, or plugin adds connects in Claude Code only if it's on the list.